**Is it possible to put a bare number where the Anthropic Go SDK's types demand an object? The compiler won't have it.**

Yes, with the generic function `param.Override[T](any)`. The type parameter names the request struct that you are standing in for, and the argument is the custom value that gets sent in its place. With `anthropic.FooParams` as a placeholder type, this sends the number 12 rather than an object:

```go
custom := param.Override[anthropic.FooParams](12)
```

`param.Override` substitutes a value for an entire struct. To add or overwrite individual keys in the request body while keeping the struct, call its `.SetExtraFields(map[string]any)` method instead, and pass that method trusted data only.